**Seasonal forecast: a tutoring app returns from summer break on the Claude API**

Our Build tier organization runs live tutoring on Claude Haiku 5.5 through the Messages API. Traffic is low all summer and jumps on the first school day. We also need 250,000 practice questions generated.

**Where we start.** The ramp limit, a cap on how fast token usage on a model can grow, comes back down after lower usage. We expect it to be well below last spring's peak. It can't fall under the starting amount, but that amount varies by model and can change, so the forecast assumes no fixed figure.

**How it recovers.** Each minute we may use up to one step more than our highest recent per-minute usage of the model. Successful traffic raises the limit until it meets our rate limit. Opening classes in waves suits that shape.

**What counts.** Ramp limits can apply to any model, and input and output tokens are tallied separately. Tokens read from the prompt cache are excluded, while uncached input and cache writes are included, as with cache-aware input tokens per minute (ITPM). The first use of each cached lesson counts; later reads of it don't.

**Where the bulk work goes.** Question generation moves to the Message Batches API, which isn't subject to ramp limits. Its own limits are shared across all models: a requests per minute limit to all API endpoints and a cap on batch requests (the parts of a batch) queued at once. Build allows 2,000 requests per minute, 300,000 queued batch requests, and 100,000 per batch. Batches of 100,000, 100,000, and 50,000 fit together if other work holds no more than 50,000 places.